**Question:** Beginner question, sorry! Is a "JWT-SVID" some special token format? And what's the `spiffe://` string that goes with it? I need my service to reach the Claude API.

**Answer:** There's nothing exotic about the format: a JWT-SVID is an ordinary signed JSON Web Token (JWT).

The `spiffe://` string is the workload's SPIFFE ID. SPIFFE, the CNCF standard for workload identity, assigns each workload a stable identity URI:

```text
spiffe://<trust-domain>/<path>
```

SPIRE, the open-source reference implementation, issues that identity as a JWT-SVID on demand through its Workload API, and the SPIFFE ID appears as the token's `sub` claim. To federate with the Claude API, your service presents the JWT-SVID to Anthropic's token-exchange endpoint, where a Workload Identity Federation rule has to match its SPIFFE ID.